Azure subscriptions that use Claude belong on the list, as do AWS accounts, Google Cloud projects (identified by project number) and your other Claude organizations. Beside those IDs, prepare a link to any Claude-based product with a brief description, and answers on whether outsiders use it and can prompt the model. Line up a security contact whom Anthropic can reach 24/7; Claude Platform applicants need one on their own email domain. All of it goes into the Enterprise Frontier Safeguards (beta) application.